A developer never creates the record of which encryption keys and storage buckets a user profile uses for Claude on Google Cloud's Agent Platform, because every user profile already has one. Deleting that record is not possible either, and the available actions are reading and updating. To stop using keys or buckets, update the record and set the relevant control to `"disabled"`. In the beta Claude API, this per-profile record is the `BetaGoogleManagedDataControls` object.